**I thought `search` was the only tool in the monday.com connector for finding information. Am I missing others?**

You are missing several. In the monday.com connector listed in the Claude marketplace, `search` is one of a group of tools for reading and finding information. That group also includes `get_board_items`, `get_board_and_project_status_insights`, `get_updates`, `list_users_and_teams`, `list_automations`, `get_user_context` and `get_monday_knowledge`. The names point to what each one concerns: board items, board and project status, updates, users and teams, automations, user context and monday.com knowledge. The listing separately says that agents can answer questions using monday.com's official knowledge base.